**There are two flavors of Claude on Google Cloud and two Bedrock listings, and I've lost track. Which ones support prompt caching with Messages API requests?**

All four do. Prompt caching, the feature that reuses a prompt prefix once you opt in with `cache_control`, has the status Available through the Messages API, for all models, on seven platforms:

- Claude API
- Claude Platform on AWS
- Claude Models on Google Cloud (Anthropic managed)
- Claude Models on Google Cloud (Google managed)
- Amazon Bedrock
- Amazon Bedrock (bedrock-runtime)
- Microsoft Foundry

That list describes the Messages API only. Prompt caching in Managed Agents has a different status, Beta, and is listed for just the first three platforms above.